An overnight job on Claude Managed Agents is transcribing three hundred oral-history recordings. At midnight the archivist's developer decides the speech service's key should no longer be inserted into request payloads, and assumes this means stopping the job and starting over.

No restart is needed. The key is an `environment_variable` vault credential, and its `injection_location` controls whether the real value is substituted into headers, bodies or both. An update to that setting reaches a session that is already running and takes effect on the session's next operation.

```json
{ "injection_location": { "body": false } }
```

Update fields merge individually, so `header` keeps its value, and it must be enabled or the update returns 400. Check the running code first: after the change, a placeholder placed in a body is sent to the service literally.